# Which `ant` version does your authentication setup need?

Several authentication behaviors of the Anthropic CLI (`ant`), the shell client for the Claude API, arrived in particular releases. These questions map a setup to its minimum version.

**We use Microsoft Foundry. What do we need?**
Version 2.6.0 or later, plus one of three triggers: the `ANTHROPIC_FOUNDRY_API_KEY` variable, the `ANTHROPIC_FOUNDRY_AUTH_TOKEN` variable, or the `--foundry-resource` flag. An environment that has only `ANTHROPIC_FOUNDRY_RESOURCE` set will not be routed to Foundry.

**And for Amazon Bedrock?**
Bedrock selection needs 2.15.0 or later. Either export `ANTHROPIC_BEDROCK_REGION` or pass `--bedrock-region`.

**We want a named profile to take priority over variables in the shell.**
A profile is a stored set of settings and credentials. Use `ant` 2.17.0 or later and pass `--profile <name>`. The request then pays no attention to `ANTHROPIC_API_KEY`, `ANTHROPIC_AUTH_TOKEN` or `ANTHROPIC_BASE_URL`.

**What happens on 2.17.0 if that profile is missing or logged out?**
The request fails. It proceeds only if `--api-key-stdin` or `--auth-token-stdin` supplies a credential.

**Does setting `ANTHROPIC_PROFILE` on 2.17.0 give the same result?**
No. When the profile comes from the environment variable, the key, token and base URL variables keep their precedence.

**Is any command exempt from the flag?**
Yes: `ant beta:worker` ignores `--profile`.

| Behavior | First version |
|---|---|
| Microsoft Foundry selection | 2.6.0 |
| Amazon Bedrock selection | 2.15.0 |
| `--profile` ignores the key, token and base URL variables | 2.17.0 |